**Scenario: a customer stops using its Claude provider and closes the EFS bucket to Anthropic**

A customer once applied the Terraform setup for an Enterprise Frontier Safeguards (EFS) bucket in Amazon S3, using an organization ID from a company that offers Claude. At that time it gave the company its AWS account ID, bucket name and region, and the company registered the bucket and pressed "Test setup". For the same reason, the customer's questions now go to that company rather than to the Claude Console or Anthropic.

An engineer first tries `terraform destroy` with no targets. Terraform refuses, since the key, the bucket, its settings and its policy are marked `prevent_destroy`. Deleting their blocks would be worse: the next apply would destroy those resources unless `terraform state rm` had been run on each.

The correct route starts with reading "Stop using your bucket" in Anthropic's documentation. The engineer then removes only the seven roles and their policies, with the original region and values:

```bash
AWS_REGION=us-east-1 terraform destroy "-target=aws_iam_role.anthropic" \
  "-target=aws_iam_role.transcripts_and_review" \
  -var "bucket_name=<bucket name>" -var "organization_id=<organization id>" \
  -var "region=us-east-1" -var "user_profile_id=<user profile ID>"
```

Warnings about `-target` are expected. A later apply with the same values would create the roles again.

The bucket, its lifecycle rules and the key remain, so expiry continues. Transcripts expire after `transcripts_expiry_days`, 28 by default, and their noncurrent versions 3 days later. Summaries follow the shorter of the two expiry variables and stay noncurrent for at most 3 days. Cases, notices and responses expire after `review_expiry_days` and stay noncurrent that long again unless all versions are deleted. Retained data stays until the customer deletes it.